**A base URL that no longer reaches the remote session**

A data engineer on Windows keeps several `ANTHROPIC_*` and `CLAUDE_*` variables in her computer's environment, including a cloud provider's base URL. After updating Claude Desktop, her Code session in WSL still picks up her numeric and on/off values, but the base URL is missing.

Claude Desktop v4.29.0 (2026-10-27) changed which `CLAUDE_*`, `ANTHROPIC_*` and `DISABLE_*` variables SSH and WSL sessions take from the computer's environment. Most settings, on/off values and numbers still go through. Most other text, such as a cloud provider's key or base URL, goes only if it is saved under Environment variables in Claude Desktop.

The fix is to save the base URL under Environment variables, along with any cloud provider key that the session needs. The same rule applies to Code sessions over SSH.